After an upgrade, reviewers tell Luis that they no longer see the comment showing how far Claude has got on a pull request. In Claude Code Action v1.0, automation mode, which a `prompt` input selects, does not create tracking comments by default, to reduce noise. The migration checklist has an optional step for this: add `track_progress: true` if tracking comments are needed in automation mode.

```yaml
- uses: anthropics/claude-code-action@v1
  with:
    track_progress: true
    prompt: |
      REPO: ${{ github.repository }}
      PR NUMBER: ${{ github.event.pull_request.number }}

      Review this PR for security issues
    anthropic_api_key: ${{ secrets.ANTHROPIC_API_KEY }}
```

The input works only with certain pull request and issue events, and using it with an unsupported event causes an error. The checklist's last item is to test the workflow in a non-production environment.